**So I wrote an agent for my Claude Code plugin, I keep typing things that ought to bring it up, and nothing happens. Where do I even start looking?**

The plugin-dev agent triggering guide gives three checks for an agent that isn't triggering. First, read the `description:` field in the agent file's frontmatter and confirm that its prose names the right trigger scenarios. Second, compare the scenarios in the agent body with the phrasings the user really uses, since they need to cover those. Third, see whether a more-specific competing agent is winning the routing decision, meaning the choice of which agent to dispatch. The guide's fix has two parts: add or expand the scenarios in the body, and tighten the prose summary in `description:`.